**How to try out a tool-using Claude support bot in a local Streamlit chat (Python)**

Tool use connects a Claude support agent to live data and to actions. Typical tools look up customer information, retrieve order details or cancel an order for the customer, an approach outlined in Anthropic's "tool use: customer service agent" cookbook recipe. The sample in Anthropic's customer support agent guide has one tool, `get_quote`, and these steps exercise it.

**1. Check the entry file.** `app.py` defines `main()`, which sets up the chat interface, and it opens with three imports:

```python
import streamlit as st
from chatbot import ChatBot
from config import TASK_SPECIFIC_INSTRUCTIONS
```

**2. Start the app.**

```bash
streamlit run app.py
```

**3. Ask for a quote.** Supply the make, model, year, mileage and driver age, which are the tool's required inputs. When the response ends in a `tool_use` block, `ChatBot` runs the function and adds the tool call and its `tool_result` to the history as lists of blocks.

**4. Confirm that the chat shows only text.** A type check in the display loop renders a message only when its content is a string, so tool use blocks are ignored:

```python
for message in st.session_state.messages[2:]:
    # ignore tool use blocks
    if isinstance(message["content"], str):
        with st.chat_message(message["role"]):
            st.markdown(message["content"])
```

**5. Move on to evaluation.** One successful chat does not establish that the bot is production ready. Readiness is determined through a systematic evaluation that uses quantitative and qualitative methods together. Base a strong empirical evaluation on your defined success criteria, then use it to optimize the prompts.